**Completing plugin names while typing in Claude Code**

Typing out an exact plugin name or subcommand by hand became less necessary in Claude Code on May 29, 2026. Version 2.1.157 began suggesting installed plugin names, plugins from marketplaces that Claude Code knows about, and subcommands as arguments were entered. These completions applied to the arguments of one slash command, the plugin command `/plugin`.